**`/help`, `/resume` and `/login` in Claude Code**

`/help`, `/resume` and `/login` are commands typed at the prompt inside a running Claude Code session. `/help` lists the available commands. `/resume` continues a previous conversation. `/login` switches to another account or re-authenticates. A session is started by running `claude` in a project directory, and these commands are entered once the prompt appears.